`scope` and `version` are string fields on every object in Claude Code's `claude plugin list --json` output. `scope` is `user`, `project`, `local`, or `managed` for installs; `user` or `project` for skills-directory plugins; `session` for session-only plugins; `synced` for plugins synced from claude.ai; and `user` or `managed` for built-in plugins. `version` is the version Claude Code computed at install for a marketplace install. Any other plugin reports its manifest's `version`, or `unknown` when the manifest declares none.

```bash
claude plugin list --json
```